**Okay, so I've got nodes and edges. What does Claude actually do with the graph after that?**

Two stages follow in the Claude Cookbook knowledge graph pipeline, both running on `claude-sonnet-5-5`.

Summarization gives the graph's hub nodes profiles synthesized across every document that mentions them, with structured time ranges and traceable key facts.

Querying handles multi-hop questions, whose answers chain facts from several documents. The pipeline serializes a subgraph into text lines and asks Claude to answer only from them, citing the supporting edges. An edge looks like this:

```
(Neil Armstrong) --[commanded]--> (Apollo 11)
```

Answers are therefore grounded in the graph you built instead of in pretraining. On a private corpus where Claude has no prior knowledge, only the grounded answer works at all.